**`project_tags` reports the full set after an update**

An object of type `project_tags` is the beta Admin API's reply when a Claude Enterprise organization updates the labels on a claude.ai project. It carries `claude_project_id` and a `tags` map holding every tag that the project has after the change, including ones the request didn't mention. The Python SDK lets you loop over the map:

```python
import anthropic

client = anthropic.Anthropic()

project_tags = client.beta.organization.apps.projects.tags.update(
    "claude_proj_01KGp4eZNug9ri4kE35RSppq",
    tags={"team": "research"},
)

for key, value in project_tags.tags.items():
    print(f"{key}: {value}")
```